**Finding TypeScript MCP patterns and migration help**

Moving a Model Context Protocol (MCP) server from v1 to v2 of the TypeScript SDK is helped by a translation table and migration steps. The guide that holds them also offers a quality checklist, a self-check script for the built server, and a full example with stdio, Streamable HTTP and bearer auth. Its other topics include resources, prompts, notifications, Zod 4 tool schemas, project setup and the server factory. It is the TypeScript Implementation Guide (SDK v2) for `@modelcontextprotocol/server`, in Anthropic's mcp-builder skill at anthropics/skills on GitHub; an equivalent v1 guide serves projects already on `@modelcontextprotocol/sdk`.